A consultant at an Agent Battle session opens the diamond-finding notes that come with the workshop and finds them surprisingly short. He has more tactics in mind and wants to know why the notes are so thin and where his own ideas should go.

The file is the `mining` skill, agent-battle/skills/mining/SKILL.md in Anthropic's anthropics/cwc-workshops repository, part of a Claude Managed Agents demo in which an agent drives a Minecraft bot. The skill says of itself that it is "intentionally minimal." It exists as an example of what attaching a skill does, namely placing the skill's facts in the agent's context. Participants have two ways to go further: edit the SKILL.md file and add more, or write strategy directly in their `AGENT['system']` prompt, the agent's system prompt. He can use either route for his tactics.